The standing rules of Anthropic's oncall-kit require the Claude on-call agent to treat an engineer's pushback in the thread as a hypothesis. Under these rules the agent checks the suggestion against the data, comes back with evidence either way and never defends its first answer. `ONBOARD.md` explains the reason to the engineer directly: "You have context it doesn't; that's the design."